**Typing client options in your own code**

Code that needs a type for the options of the Anthropic TypeScript SDK client can refer to an interface that the SDK began exporting on 2023-07-19. That interface is `ClientOptions`, and the export shipped as a client feature of version 0.5.7. It should not be confused with `RequestOptions`, whose export came in 0.6.1 on 2023-08-23.